During review of a pull request titled "Keep the agent offline", a senior developer at a sheet-music store spots a single line in the toolset: `BetaManagedAgentsWebSearchToolConfigParams::with(enabled: false)`. The author assumed that one switch covered everything to do with the web.

It covers only `web_search`. The agent toolset of Claude Managed Agents has a second web tool, `web_fetch`, and the PHP SDK gives each tool its own configuration class. Disabling both takes two entries in `configs`:

```php
BetaManagedAgentsAgentToolset20260401Params::with(
    configs: [
        BetaManagedAgentsWebFetchToolConfigParams::with(enabled: false),
        BetaManagedAgentsWebSearchToolConfigParams::with(enabled: false),
    ],
),
```

This toolset goes in the `tools` array of `$client->beta->agents->create()`. The syntax needs PHP SDK 1.0.0 or later, because earlier versions require a `type:` argument on most `::with()` calls. Either tool should be enabled only when the job as described needs the web.